A chief of staff already has two headline percentages from another company's AI trial, but her CEO asks what changed in day-to-day work. Anthropic's case study on GitLab's initial Claude for Work pilot lists three results beyond the 98% satisfaction among surveyed team members and the 25–50% productivity gains.

First, GitLab saw significant time savings in content generation and in RFP responses, the replies a vendor writes to a request for proposal. Second, collaboration and skill sharing across teams improved. Third, team members became more likely to take on complex tasks. The case study states these three gains in words and attaches no percentages to them, so she can report them to the CEO as qualitative findings from GitLab's pilot with Claude for Work.